On Monday morning, Hana's receiving service began rejecting every message from Claude Code Security as having a bad signature. She hasn't deployed anything in two weeks and suspects that someone changed the shared key.

The Claude Compliance API activity feed lets her check. When the HMAC signing secret for a Claude Code Security webhook is rotated, the feed records a `claude_code_security_webhook_secret_updated` activity:

```
GET /v1/compliance/activities?activity_types[]=claude_code_security_webhook_secret_updated
```

The required `webhook_id` field identifies the webhook whose secret was rotated, so Hana looks for records with her webhook's ID. The required `actor` shows who did it, and the optional `created_at` lets her compare the timing with the first rejection. A page can hold fewer than `limit` activities while `has_more` is `true`, so she keeps paging until `has_more` is `false`.